Applying to the Anthropic verification program that fits a use case, or reaching out to an Anthropic, AWS, or Google Cloud account team, is how an organization requests a Claude model that is not open to everyone. Only verified organizations receive it; the Cyber Verification Program is one such program. The model costs the same as Claude Fable 5.1 and matches its specifications and capabilities. It is called Claude Mythos 5.1.